# Reading the status code: 400 or 404 on a request with async tools

Requests to the Claude Messages API that use async tools can fail with either status, and the two point to different causes. In this lookup, a running result says that a call is still in progress, a late result answers an earlier call in a later message, and the wait tool is the `tools` entry that Claude calls to wait.

## 400 errors

| Check | Rule |
| --- | --- |
| The `fallbacks` list | If the request has the wait tool, a running result, or a late result, every listed model must support async tools. `fallbacks: "default"` skips unsupported models instead, and the refusal stands when none remains for its category. |
| Wait tool availability | A request with a running or late result needs the wait tool available after the last message. Look at your mid-conversation tool changes (beta). |

## 404 errors on a message thread

A continue request is any thread request after the first one. These results are expected to return `thread_not_found`:

| Result sent | Condition |
| --- | --- |
| Running or late | The tool was defined by a `tool_addition` block (beta). |
| Running or late | The preceding response has an unfinished server tool call, MCP connector call, or run of Claude's code. |
| Late | The preceding response ended the turn, and the thread's `tools` has a server tool. |

The list isn't complete, and placement can also be at fault. A late result belongs in the continue request's first message, before any text. In another position it can produce a 404 error or the `unexpected tool_use_id` error.